Staging and production for a wine-pairing assistant live in separate Claude API workspaces. A configuration slip left the production retry function reading the staging key, so refusals from `claude-sonnet-5-6` arrived in production while the second attempts left from staging.

Those second attempts carry a fallback credit token. With fallback credit (beta header `fallback-credit-2026-07-01`), a refusal can include a token that spares the retry on another model from paying to cache the conversation twice. Sent from the staging workspace, the token produced this 400 `invalid_request_error`:

```text
fallback_credit_token: does not belong to this workspace
```

The retry has to come from the workspace that got the refusal, which here means pointing the retry function at the production key and resending within 5 minutes. Amazon Bedrock and Claude Models on Google Cloud (Google managed) have no workspaces; there the token is bound to the caller identity.